**Pasting the Claude Code install command into the wrong Windows shell**

Windows has separate native Claude Code install commands for CMD and PowerShell, and a mix-up produces a recognizable message. A user in CMD who runs the PowerShell line, `irm https://claude.ai/install.ps1 | iex`, sees `'irm' is not recognized as an internal or external command` and should switch to the CMD line. A user in PowerShell who runs the CMD line, `curl -fsSL https://claude.ai/install.cmd -o install.cmd && install.cmd && del install.cmd`, may see `The token '&&' is not a valid statement separator`, which signals that the PowerShell line is the one needed.